Expense rules at a consulting firm were rewritten this quarter, and the developer of the staff finance bot wants the handbook looked up on every single question. A line in the prompt saying "always search first" feels like a request, not a guarantee.

The Claude Messages API can force the call with the `tool_choice` parameter. In a RAG (Retrieval-Augmented Generation) flow, naming the custom search tool there makes the retrieval step run every time. With the Python SDK and `claude-opus-5`, where `knowledge_base_tool` is the tool definition named `search_knowledge_base`:

```python
response = client.messages.create(
    model="claude-opus-5",
    max_tokens=1024,
    tools=[knowledge_base_tool],
    tool_choice={
        "type": "tool",
        "name": "search_knowledge_base",
        "disable_parallel_tool_use": True,
    },
    messages=[{"role": "user", "content": "What is the hotel limit?"}],
)
```

The app then runs its search and returns the handbook passages as `search_result` blocks in a tool result, with citations enabled, so the final answer can cite them.